**As an admin, can I stop Claude Desktop sessions on certain managed computers from auto-connecting to Remote Control when our server-managed settings have `remoteControlAtStartup` set to `true`?**

You can, on Claude Desktop v4.4212.0 or later. Set `remoteControlAtStartup` to `false` in each computer's highest-ranked MDM policy or managed settings file. Desktop sessions there then stop connecting automatically, even though the key is `true` in server-managed settings. A user-level `HKCU` registry value is the wrong place for this, so don't use one.

This only affects automatic connection to Remote Control, the feature that shows Claude Code sessions on a person's other devices. People can still turn it on for a session themselves. To prevent that as well, use the admin console.